**`credential_auth_required` (Claude Tag API)**

`credential_auth_required` signals that an update to a Bundle credential needed the secret and didn't include it. The Claude Tag API, in beta for Claude Enterprise organizations only, returns it with status `400`:

```text
auth: must include the secret in an update that lets the credential match more requests or changes another field of auth
```

Two kinds of update need the secret: one that lets the credential match more requests, and one that changes another field of `auth`. Send the update again with the secret in `auth` (`Auth` in C# and Go).